# Troubleshooting: a Claude Enterprise MCP tunnel on Docker Compose after a config edit

This entry covers an MCP tunnel in Claude Enterprise that runs under Docker Compose, with the proxy in the `mcp-proxy` service and the tunnel client in the `tunnel-client` service. The standard way to deploy edits made in `config/` is this command, called the recreate command below:

```bash
docker compose stop tunnel-client &&
  docker compose up -d --force-recreate mcp-proxy tunnel-client &&
  sleep 5 && docker compose logs mcp-proxy
```

**Open calls were cut during the change.** Check whether someone restarted the proxy by itself, which can cut open calls. The recreate command stops the tunnel client first and then creates both containers together.

**The host took no new requests for a while.** A gap is expected with the standard procedure. It lasts until the open calls end and the new tunnel client connects. A separate no-gap procedure exists, which starts a second Compose project before the first one stops.

**The proxy log lacks `mcp-proxy listening`.** Run `docker compose stop tunnel-client` so that this host takes no requests. Correct the error, then run the full recreate command again, not just a part of it.

**The tunnel client log lacks `relay authenticated`, or contains `at capacity`.** Read the log with `docker compose logs tunnel-client`. A healthy result has the `relay authenticated` line and no `at capacity` line. For any other result, look up the cause among the tunnel client errors.